Malformed JSON from a subagent counts as an error in the StockPilot workshop, and the main inventory agent is instructed not to guess its way past it. Strict parsing applies to a reply of this shape:

```
{forecast_qty, confidence, method, flags}
```

The four fields carry the forecast quantity, a confidence value, the method used and any flags. The rule appears in the workshop's `forecasting` skill and governs the result that the `forecaster` subagent hands back after analyzing sales history in its own context.